Rafael, a protocol hobbyist, has answered every comment on his Model Context Protocol (MCP) proposal and feels it is finished. He wants the people who lead the project to look at it, and is drafting direct messages to several of them.

The path set out in SEP-1850, accepted on 2025-11-28, runs through his sponsor instead. A sponsor is the Core Maintainer or Maintainer who champions a SEP (an MCP proposal). When the SEP is ready, the sponsor initiates formal review by moving it from `Draft` to `In-Review`. The sponsor also raises it to the Core Maintainers, ensuring that the SEP is presented at the Core Maintainer meeting and that author and sponsor present. Rafael can tell his sponsor that he considers the draft ready, and he should prepare to present it at that meeting along with the sponsor.